The single-agent-loop skill from Anthropic's single agent loop kit does not need an existing eval to start. If the user has none, or none that tests the whole system, the skill asks for a safe way to run the system on a test request and for some real requests. It drafts about ten tasks, then has the user correct what done means for each one before it runs them.